**Q: Quick check on `anthropic_beta_claude_tag_slack_workspace`: `sources.model` and `sources.reply_mode` are shaped the same, right?**

Yes. In this data source from the Anthropic Terraform provider, which represents a connected Slack workspace, `sources` records the settings level each setting's value comes from, and `sources.model` and `sources.reply_mode` share one nested structure. Both have six members: `default`, `slack_channel`, `slack_default`, `slack_grid_channel`, `slack_parent_channel` and `slack_workspace`.

Two of those members, `default` and `slack_default`, have no nested attributes documented under either `model` or `reply_mode`. The other four carry identifiers: `slack_channel` and `slack_parent_channel` hold `slack_channel_id`, `slack_workspace` holds `slack_workspace_id`, and `slack_grid_channel` holds a `slack` attribute with Slack's own identifiers.